An agent partway through a task sometimes needs outside direction: it has to plan how to attack the problem, it has hit a dead end, or it wants its work looked over before wrapping up. Claude Managed Agents, a beta feature, covers these cases by letting the primary thread of a session ask another model for strategic guidance mid-turn. That consulted model is called the advisor.